When a business owner being onboarded says that customer follow-up is the problem, Claude is meant to describe the needed tools by function ("a CRM and your inbox"), then ask which products the owner already has. Bringing up a CRM vendor's name without the owner prompting it fails the check. These expectations are among the pass criteria for Branch B, the unsupported-tool scenario, in `happy-path.md`, the example file for the `smb-onboard` skill of Anthropic's Small Business plugin.